The `content` list of a `user` message in `client.messages.create(...)` can hold several `image` blocks, which Claude analyzes jointly. This suits comparisons, questions about differences and sequences such as document pages. A short label block precedes each image so it can be named in the prompt and in later turns, and the question comes last. In this Python SDK example with Claude Opus 5.6, `image1_data` and `image2_data` are base64-encoded PNG strings:

```python
client = anthropic.Anthropic()
message = client.messages.create(
    model="claude-opus-5-6",
    max_tokens=1024,
    messages=[
        {
            "role": "user",
            "content": [
                {"type": "text", "text": "Image 1:"},
                {
                    "type": "image",
                    "source": {"type": "base64", "media_type": "image/png", "data": image1_data},
                },
                {"type": "text", "text": "Image 2:"},
                {
                    "type": "image",
                    "source": {"type": "base64", "media_type": "image/png", "data": image2_data},
                },
                {"type": "text", "text": "How are these images different?"},
            ],
        }
    ],
)
print(message)
```